**If a retry gives my plugin a duplicate version, I'll just delete the extra one, right?**

You can't: the Plugins API has no way to delete a single version. Duplicates are also possible, since no endpoint of this API accepts an `Idempotency-Key`. Repeating Create a plugin or Create a version can therefore store the same files twice.

Before you resend a failed upload, use its response to work out whether it was stored, and check when the response leaves that open. Those checks are read requests. A key holding only `write:plugins` cannot make them, so give the uploading key a read scope as well as `write:plugins`.